**Q: We don't subscribe to a research provider. Can `/pre-meeting` pull a few market articles off the web for my talking points?**

It won't on its own initiative. This skill in Anthropic's Claude for Financial Advisors plugin takes outside content only from a connected, vetted provider (for example Capital Group or BlackRock), cited to what that provider returned in the run. Claude's own web searches and memory are excluded, on the reasoning that unverified content that sways a client's decision is a liability.

With no such provider connected, a market topic becomes a plain-English discussion point with nothing outside cited. If you ask for articles, the skill has Claude search as you asked and say plainly in chat that no vetted provider is connected, so the results are from the web and not vetted.